Marco runs a small print shop and has an Ultra plan. He wants Claude to operate his layout program, which has no connector (a direct integration with Claude), but he can't find the switch that allows it.

He's looking for computer use, the beta feature for Pro, Max, and Ultra plans that lets Claude click and type in desktop apps from Cowork or Claude Code. The control is a toggle called Enable computer use in the Claude Desktop app, and it can sit in either of two places:

1. Open Settings > Capabilities and look for the Computer use section.
2. If that section is missing, go to Settings > System and look under This computer.

Marco turns the toggle on wherever it appears. The feature carries risks, since no sandbox separates Claude from his applications, so he should monitor its work, especially early on.